**Naming a Claude Code session at launch, and loading several plugin folders**

*My launch script passes two paths after a single `--plugin-dir`, the way I learned it. Is that still valid? And can I label the session from the same command?*

The two-path form is outdated. Claude Code 2.1.76 (March 14, 2026) updated `--plugin-dir` to accept only one path, a change made to support subcommands. For multiple directories, repeat the flag. That release also added `-n` / `--name <name>`, which sets a display name for the session at startup. Combined, with example values:

```
claude --name billing-refactor --plugin-dir ./plugin-a --plugin-dir ./plugin-b
```

The short form `-n billing-refactor` sets the same display name as `--name billing-refactor`.